After a Keycloak administrator restores a setting that was altered for a check, the tool call that was just made has to succeed when the test agent repeats it. The repeated call can't reuse the earlier session: like the first call, it needs a new session plus a vault credential with every scope. This cycle of change, call, and undo applies to each negative test of a realm that accepts workload authorization grants from a self-hosted Claude Managed Agents deployment.